**Where a scheduled run's pushed work ends up**

After a Claude Code cloud scheduled task (formerly a routine, currently in research preview) has pushed changes, the destination depends on what the task's prompt said. A prompt that names a different branch for the push sends the work there. When the prompt gives no such direction, look in the repository for a branch whose name begins with `claude/`, which is the prefix Claude uses by default.